**It's only a testing tool, so I assumed the MCP Inspector would accept our plain-HTTP staging token endpoint for enterprise-managed login. Why is the request refused?**

The MCP Inspector applies transport rules to every token request in enterprise-managed authorization, the mode where you sign in through an enterprise identity provider (`oauth.enterpriseManaged`). Each such request is refused unless its token endpoint uses `https`. The only exception is a loopback host, which may use `http`. A staging host elsewhere on the network therefore needs `https`, while a token endpoint on loopback works over plain HTTP.

Redirects are restricted too. An enterprise-managed token request follows a redirect only when the target stays on the token endpoint's own origin, so a redirect that points to a different origin is not followed.